`access_transparency_not_approved` is one of three approval error codes that Anthropic can return, with a 400 error, in a workspace with Enterprise Frontier Safeguards (EFS) on. It also appears outside that setting: a platform's workspace without EFS can return it too. A platform on Claude Platform that sees the code there follows the guidance for customers without EFS when handling those requests.